**An error on the work laptop**

Jonas is a contractor who was issued a Windows laptop by his client's IT department. His project is in Ubuntu under WSL 2. When he picks that distribution for a new session in the Code tab of Claude Code Desktop, the start fails with a message saying the device is managed. He considers reinstalling Ubuntu.

The message points elsewhere. A WSL session is a Claude Code Desktop session that runs inside a WSL 2 distribution, and on devices managed by an organization such sessions may be unavailable. When session start fails with a message that the device is managed, the organization's administrator controls that restriction.

Jonas should take the message to the client's administrator and explain that his repository lives in the distribution's filesystem. For administrators, the relevant topic in the deployment guide is how settings reach devices.